Claude Code tells Wen at startup that two skill or command names were refused, but it doesn't say which. He has forty skills, and he has been opening their folders one after another. Every name looks normal on screen.

Claude Code's debug log answers the question directly. Wen launches a session from his shell with the debug flag:

```shell
claude --debug
```

He then searches the debug log for `[names]`. Each name that the startup notice counts has one line there, so a count of two gives two lines. Since the refused characters can be invisible, the line spells some hidden characters out as codes, which shows where in the name they sit. A zero-width space, for example, appears as `\u{200B}`. With the position known, Wen can rename the folder or file, or edit the `name:` line.